**`authentication_error` and `permission_error` in Claude Managed Agents**

`authentication_error` comes with HTTP status 401 and means the API key is invalid or missing. `permission_error` comes with status 403 and means the API key has no permission for the operation requested. Both are values of the inner `error.type` field returned by Managed Agents endpoints, which are in beta. Those endpoints accept the key in the `x-api-key` header or as `Authorization: Bearer <key>`.